**Q: My Java app runs on EC2 with no region variable set. Can the Anthropic Java SDK figure out the region for Claude in Amazon Bedrock by itself?**

It can look, provided you build the backend with `BedrockMantleBackend.fromEnv()`. That call is the only point at which the Java SDK reads the environment. It uses the default AWS Region provider chain, which also checks your AWS config file and EC2 instance metadata, so the chain has places to look beyond environment variables.

```java
import com.anthropic.bedrock.backends.BedrockMantleBackend;
import com.anthropic.client.AnthropicClient;
import com.anthropic.client.okhttp.AnthropicOkHttpClient;

AnthropicClient client = AnthropicOkHttpClient.builder()
    .backend(BedrockMantleBackend.fromEnv())
    .build();
```

The resulting client sends Messages API requests to the `bedrock-mantle` endpoint.